**Is staying under the Managed Agents request limits enough?**

*I've built on other Claude APIs for years. Now I throttle Claude Managed Agents calls to stay below 300 creates and 1,200 reads per minute. Do those numbers replace my organization's usual limits?*

They add to your usual limits and don't replace them. The endpoint limits for Claude Managed Agents (beta, header `managed-agents-2026-04-01`) are 300 requests per minute for create endpoints and 1,200 requests per minute for read endpoints such as retrieve, list, and stream, both counted for each organization. Your organization-level spend limits still apply, and so do the rate limits of your usage tier. A throttle that tracks only the two endpoint numbers therefore covers part of the picture. Check your spend limit and usage-tier rate limits too when you size the workload.